Letting people through to the Claude Console for Claude Models on Google Cloud (Anthropic managed) takes the **Service Settings** privilege in the Google Admin console, and the result may need up to 24 hours. The administrator opens **Security > Access and data control > API controls**, clicks **Manage App Access**, then clicks **Configure new app** under **Configured apps**. After selecting the app, the administrator sets **Scope** and **Access to Google data** and ends with **Finish**. The app is located by searching for its client ID:

```text
713353885684-ipfv4m15r2hpjl35kb76napu1lghk3mc.apps.googleusercontent.com
```